A teammate shared a page laying out three database schema options with backend developer Hiro, who now wants Claude Code to implement the second one. He started copying paragraphs from the browser into his terminal, and the tables came out mangled.

The shared page is a Claude Code artifact, an interactive web page on claude.ai (Pro, Max, Ultra, Team, and Enterprise plans), and Claude can read it directly. Hiro either gives Claude the artifact's URL or runs `/artifacts`, which lists artifacts shared with him, and attaches it from there.

Claude Code can also save the page's full source to a local file, which Claude can open. Hiro may see an approval prompt first: in plan mode, for example, Claude Code asks before its Artifact tool reads an artifact made by someone else in his organization.